**Intermittent 400s after trimming old turns**

An agent on Claude Opus 5.5 that trims old tool results could see one request accepted and a later one rejected with a 400, because its replayed `thinking` blocks fail the preserved-thinking check against the altered history. The same uncertainty holds on Claude Fable 5.1, Claude Sonnet 5.5 and Claude Haiku 5.5. Anthropic recommends only appending to the history, or opting in to enforcement, and otherwise coding for error and no error alike. The uncertainty applies while one field stays unset, and setting it is the opt-in: `prefix_mismatch_behavior`.